**Q: What does Claude Code do if one of the server entries in my plugin's `.mcp.json` is malformed? One of my servers has just vanished.**

When a server entry in a plugin's `.mcp.json` fails the schema, Claude Code drops that server. It also records a line in the debug log with this form:

```text
Invalid MCP server config for <server> in <path>
```

To see the line, run `claude --debug` and open `~/.claude/debug/<session-id>.txt`, since the flag prints nothing to the terminal. You can also locate the bad entry without loading the plugin. Run `claude plugin validate` in your shell on the plugin directory, and it reports the entry as an error. That check needs v2.1.281 or later, because earlier versions of the command didn't check `.mcp.json`.